`passport_ai_suggested_questions` and `passport_ai_summary` are the names of two tools made available to Claude by a market intelligence connector. They belong to Euromonitor Passport, the connector that answers market questions in natural language using proprietary data and expert analysis from Euromonitor International's Passport. Its Claude marketplace listing names these two tools and no others.